Hold the prompt back until the live connection exists. That rule applies to a TypeScript client that handles Claude Managed Agents custom tool calls with the basic streaming loop. The `user.message` event, sent with `client.beta.sessions.events.send`, waits for one earlier step, the awaited call that opens the session's event stream: `await client.beta.sessions.events.stream(session.id)`. The client then reads `agent.custom_tool_use` events from that stream with `for await`. The opposite order holds for the reference custom tool loop, which is started after the message and reads the history first.